**Q: Preservation duties are basically uniform across US courts, so I can take the legal-hold skill's draft analysis as settled, right?**

That is mistaken on both counts. The legal-hold skill in Anthropic's litigation-legal plugin (anthropics/claude-for-legal) states that preservation duties vary materially by forum. It says federal common law, via Zubulake, Residential Funding and Rule 37(e), differs from state practice; that states differ from each other on trigger timing, scope, sanctions and spoliation remedies; and that regulatory preservation obligations such as SEC Rule 17a-4 and HIPAA overlay civil rules in some matters. The trigger, scope and sanctions exposure cited in its draft are only a starting-point read for the forum named in the matter. The skill says to confirm them with counsel before issuing, refreshing or releasing a hold.